Gareth has used Claude Code through many upgrades. He notices it rings the terminal bell when tasks finish, but a search of `~/.claude/settings.json` and his project's settings files turns up nothing about notifications.

There is one more place to look: `~/.claude.json`. Older versions of Claude Code left some values in that file, and Claude Code still reads them for these two notification settings:

* `preferredNotifChannel`, which chooses how Claude Code notifies him when a task completes or a permission prompt is waiting, shown in `/config` as **Local notifications**
* `inputNeededNotifEnabled`, which covers phone push notifications when a permission prompt or question needs input, shown as **Push when actions required** when feature-flag fetching is on

Both keys are allowed in any settings file. A leftover `preferredNotifChannel` of `"terminal_bell"` in `~/.claude.json` would account for the bell Gareth hears.